**Q: The Claude add-in for Office logs a console warning about a key in the query string. Can I ignore it?**

No. The Claude for M365 add-ins warn when a sensitive key arrives after the `?` in the manifest URL, and from October 19, 2026 they ignore the key in that position. Six keys are affected: `gateway_token`, `azure_api_key`, `google_client_secret`, `otlp_headers`, `inference_headers`, and `mcp_servers`.

The browser sends the query string to the server on every load, and request logs record it there. The fragment, which is everything after `#`, stays in the browser. If you keep configuration in the URL, move each of those keys after the `#`. The preferred fix is a bootstrap endpoint (`bootstrap_url`) or Entra ID sign-in with `gateway_auth_source=entra`, so that no credential appears in any URL.